**What an early stop or error can mean for a streamed tool call**

If a Claude API stream closes with an `error` event, with an early stop like `max_tokens`, or with `stop_reason: "schema_enforcement_failed"`, the last tool call may have been left incomplete. Checking for only one of these outcomes would miss the other two. Together they are the ways a stream ends when a call finishes prematurely under strict tool use, the feature enabled by `strict: true` on a tool definition.